`convertYUV420ToRGB` turns a planar YUV420 buffer into a `QImage` in `QImage::Format_RGB888`, as written in the Zoom plugin's SDK wrappers guide (anthropics/knowledge-work-plugins) for Linux Qt. It takes the raw data pointer plus width and height. The Y plane begins at the start of the buffer, the U plane follows after `width * height` bytes, and the V plane follows U after a quarter of that.

```cpp
QImage convertYUV420ToRGB(const unsigned char* yuvData, int width, int height) {
    QImage image(width, height, QImage::Format_RGB888);
    
    const unsigned char* yPlane = yuvData;
    const unsigned char* uPlane = yuvData + width * height;
    const unsigned char* vPlane = uPlane + (width * height / 4);
    // ...
}
```